**The HTTP layer under a Claude API call in C#**

Most code written with the Anthropic C# SDK sees only typed objects: `MessageCreateParams` going out and `Message` coming back. Headers travel beside those bodies, and the SDK offers one mechanism for each direction.

Outgoing headers are a client setting. A dictionary assigned to `ClientOptions.ExtraHeaders` is sent on every request that the client makes. When part of a program needs other values, `client.WithOptions(options => options with { ExtraHeaders = ... })` yields a copy that sends them, and the client it was copied from keeps its own configuration.

Incoming headers are reached per call. Inserting `WithRawResponse` between the client and `Messages` makes `Create` return the HTTP response, and awaiting `Deserialize()` on that response yields the familiar `Message`.

```csharp
using System;
using System.Collections.Generic;
using Anthropic;
using Anthropic.Core;
using Anthropic.Models.Messages;

AnthropicClient client = new(new ClientOptions
{
    ExtraHeaders = new Dictionary<string, string> { ["anthropic-workspace-id"] = "wrkspc_..." },
});

using var response = await client.WithRawResponse.Messages.Create(new MessageCreateParams
{
    Model = "claude-opus-5-6",
    MaxTokens = 1024,
    Messages = [new UserMessageParam { Content = "Name three prime numbers." }],
});

Console.WriteLine(response.RequestID);
if (response.TryGetHeaderValues("anthropic-ratelimit-requests-remaining", out var values))
{
    Console.WriteLine(string.Join(", ", values));
}

Message message = await response.Deserialize();
Console.WriteLine(message.ID);
```

Two kinds of information appear in the program before the body is deserialized. The request id has a property of its own, `RequestID`, on the raw response. Rate limit headers share the name pattern `anthropic-ratelimit-*`, and `TryGetHeaderValues` looks one up by its full name and fills an `out` variable, which the `if` block prints only when the lookup succeeds.